**Using the `model` from `fallback_message` for a new thread**

The `fallback_message` entry in `usage.iterations` includes a `model` value, and you can use it to restart a Claude API message thread (beta) on the fallback model that just answered. In the new create request, set `model` to that value and omit `fallbacks`. The API stores this thread at once, and the thread remains on the fallback model. Choose parameters this model accepts: the fallback attempt might have run with settings different from yours, so values copied from your first request might be rejected.